**Q: Does `/fast` only work locally? I run most of my Claude Code work in cloud sessions.**

It isn't limited to local sessions. Claude Code 2.1.271, released September 14, 2026, added fast mode to Claude Code Remote sessions, covering both cloud sessions and sessions on self-hosted runners. The release gave two ways for it to take effect: the host's fast-mode setting, or typing `/fast` inside the session.

One condition came with the feature. Fast mode applied in those remote sessions only where your organization allows it, so neither the host's setting nor the `/fast` command turned it on otherwise. To see which version you have installed, run `claude --version`.